The retry logic in a home-brewing assistant looks for a token on each refusal from the Claude API, hoping to get credit for cached input when a second model takes over. Sometimes the field isn't in the response at all, and sometimes it is `null`. These are separate situations in fallback credit, which is in beta.

An absent field points to the first request: it needs the `fallback-credit-2026-07-01` beta. Adding the beta to the original calls is the fix. A `null` value most commonly means that the refused request read nothing from the cache, though that is not the only possible cause.

Handling of the refusal at hand is the same either way. The assistant sends the retry to the fallback model with no token.